**I'm a marketer with zero coding background. How does Anthropic's Adam Ward suggest someone like me open a conversation with Claude Code?**

Ward's approach is to say up front that he isn't technical but has a specific challenge. His opening prompt asks Claude to treat him as a product manager who deeply understands the business problem and to work with him step by step. Because he thinks out loud, he often records himself explaining the problem and hands Claude the transcript, so that it has all the business context. In his August 24, 2026 article about building a weekly digest for sales reps, the Anthropic marketer put the idea in a heading: "You don't need to code, you need to explain."